**Is my installed package new enough to list session outputs?**

*I'm on a Python `anthropic` release from before 0.92.0, and a teammate's TypeScript project lists Claude Managed Agents outputs with no trouble. What's different?*

Most likely the version. The `scope_id` parameter of `files.list`, which narrows the Files API listing to one Managed Agents session, is typed only from these releases onward:

- Python `anthropic`: 0.92.0
- TypeScript `@anthropic-ai/sdk`: 0.88.0

Older versions don't type it, so upgrade the Python package to 0.92.0 or later. After upgrading, the list call still needs the `managed-agents-2026-04-01` beta header passed explicitly through `betas`. If you can't upgrade yet, a stopgap is to ask the agent to `read` the files under `/mnt/session/outputs/` and return their contents, which works for text files only and costs output tokens.